Each time Fatima restarts her notebook, all of her school district's curriculum documents are sent off to be converted into embeddings (search vectors) again, along with the same test questions. The Python `VectorDB` class in the Claude Cookbook's retrieval augmented generation guide (published July 2, 2024) avoids that repeated work in two ways. Query embeddings are kept in a `query_cache` dictionary, so a repeated question is not embedded twice. Embeddings, metadata and the query cache are also pickled to `./data/{name}/vector_db.pkl`, where `name` is the database's name.

`load_data` checks both memory and disk before embedding anything:

```python
if self.embeddings and self.metadata:
    print("Vector database is already loaded. Skipping data loading.")
    return
if os.path.exists(self.db_path):
    print("Loading vector database from disk.")
    self.load_db()
    return
```

When the file already exists, `load_data` reads it instead of embedding the data that Fatima passed in.